`stream.text` is the text helper on the stream object that `client.messages.stream` returns in the Claude API Ruby SDK. Iterating over it with `each` yields the pieces of response text as they arrive, so a block that calls `print` writes the answer out progressively.

```ruby
stream = client.messages.stream(
  model: :"claude-opus-5-6",
  max_tokens: 64000,
  messages: [{ role: "user", content: "Write a haiku" }]
)

stream.text.each { |text| print(text) }
```

The helper yields nothing if the stream has already been consumed.